Claude in Microsoft Foundry reached general availability with two models to start: Claude Opus 4.8 and Claude Haiku 4.5. Both were offered in the Messages API with core capabilities such as prompt caching and extended thinking, supporting use cases that range from coding and agentic work to complex reasoning. Anthropic said it would continue expanding what is available in Foundry over time.